**Q: Claude Tag Slack channel in Terraform: what's inside `sources.model.slack_channel`?**

One attribute, `slack_channel_id`. In the Anthropic Terraform provider's `anthropic_beta_claude_tag_slack_channel` resource, which represents a Slack channel set up for Claude Tag, this is a read-only string holding the channel's identifier, and the value starts with `slch_`. The `slack_channel` block under `sources.instructions` contains the same attribute, so both of these paths exist:

```
sources.model.slack_channel.slack_channel_id
sources.instructions.slack_channel.slack_channel_id
```

An `slch_` identifier differs from Slack's own identifier for a channel, which starts with `C` or `G` and appears in this resource under the name `channel_id`.